# Organization rules and repository rules in Claude Approvals

Claude Approvals reads a policy file, `.claude/approvals.yml`, to decide who has to approve a GitHub pull request and when Claude may approve it. Each rule names files under `paths`, and its `verdict` says what a change to those files needs. An organization can also keep an organization policy, which is the `.claude/approvals.yml` in its config repository.

When a repository has its own root policy file as well, the two files form a hierarchy in which the organization policy is the parent. The `nested` key behaves here as it does in any parent policy file. You set it on the organization's rule, and its value settles which rules win.

**`overwrite`** is the default. If one of the repository's own rules has a `verdict` and applies to a file, Approvals uses that rule in place of the organization's rule. The substitution happens whether the repository's rule is stricter or looser.

**`inherit`** keeps both levels in play. A pull request has to meet the organization's rule and the repository's rules.

**`bypass`** gives the organization's rule precedence. When that rule has a `verdict` and applies to a file, the repository's rules for the file are bypassed, including stricter ones and ones marked `inherit`. The organization's own `overwrite` rules are bypassed too.

Consider an organization rule that asks for two people, and a repository rule that asks for one person on the same file. Under `overwrite`, the repository's rule is used and one person is enough. Under `inherit`, both rules have to be met, so the change needs two people. Under `bypass`, the repository's rule is skipped and two people are needed. If the repository's rule asked for three people instead, `bypass` would still skip it.